Kwame wants `/deploy` refused on Fridays. He wrote a Claude Code check that looks for `/deploy` at the start of each message. It works in his terminal, but a teammate in VS Code slipped past it.

His check is a `UserPromptSubmit` hook. For a typed skill or custom command such as `/deploy staging`, that hook gets the line exactly as typed, not the expanded skill content. In the VS Code extension, the `prompt` field can include the open file's path or the selected text ahead of the command, so a check on the first characters can miss it.

`UserPromptExpansion` is the hook for matching a command's name or arguments. It runs when a user-typed command expands into a prompt, matches on `command_name`, and receives `command_args`. Kwame moves his Friday rule to a `UserPromptExpansion` hook matching `deploy`.